Code downloaded from the internet and launched as a child process of a user account can read whatever that account can read. For that reason, people who run Model Context Protocol (MCP) servers on their own laptop or workstation should ask four questions of each entry in the client's configuration. Do I know what it is and still use it? Is its publisher identifiable? Is the version pinned? Does it need anything local? Unused servers get deleted, and servers with no local need belong on a remote deployment.